**We deploy Claude Opus 5 on two clouds and the strings don't even match. Before I standardize our config, what explains IDs, aliases and the pinned thing?**

Read "Model IDs and versioning" on Claude Platform: https://platform.claude.com/docs/en/about-claude/models/model-ids-and-versions. It explains how model IDs, aliases and pinned snapshots work.

The mismatch is expected if Amazon Bedrock is one of your clouds. Claude Opus 5 is `anthropic.claude-opus-5` on Amazon Bedrock and `global.anthropic.claude-opus-5` on Amazon Bedrock (bedrock-runtime). The plain `claude-opus-5` is the ID on the Claude API, Microsoft Foundry, Claude Platform on AWS, and Claude Models on Google Cloud, whether Google managed or Anthropic managed. Store the ID per platform in your config rather than assuming one string fits all of them.